To get a demo working, a developer at a weather analytics firm pasted a data provider's token straight into the instructions file that teaches Claude to produce forecast reports. The folder is now up for company-wide rollout, and the token is still in it.

This folder is an Agent Skill, a directory with `SKILL.md` and bundled scripts or resources. API keys, tokens or passwords written into Skill files or scripts are hardcoded credentials, a High-concern risk in enterprise review. They are exposed in two places: Git history and the context window.

Credentials should never appear in Skill content. The fix is to take the token out of the file and supply it through an environment variable or a secure credential store. Before deployment, the reviewer then checks the Skill's files and scripts for any remaining keys, tokens or passwords, as the review checklist requires.